**Q: The `mods/telemetry` folder in anthropics/claude-code has a plugin manifest, so I should be able to point `--plugin-dir` at it and run it myself, yes?**

That isn't what the manifest is for. Claude Code's `telemetry` mod, the plugin that lets built-in and official plugins record analytics rows, is not meant to be installed or loaded with `--plugin-dir`. The folder carries a manifest so that it reads like every other plugin, not so that it can stand alone. The mod ships inside Claude Code, and the CLI seats it itself on every build whose own analytics are on, and nowhere else. The `mods` folder holds its source, published as it is built into the binary.